Provisioning is how an owner of a Claude Team or Enterprise organization delivers a skill to all users at once. A skill gives Claude specialized knowledge or a workflow, and the owner provisions it by uploading it for the whole organization. It then shows up in each member's Skills list, marked with a team indicator. Members can toggle a provisioned skill on or off according to their own preferences.